**My breakout agent in the Agent SDK workshop should cite internal company docs in its answers. What do I turn on, and where does the content come from?**

The `knowledge` tool category handles this. It is one of the pre-built tool groups in the Agent SDK workshop (anthropics/agent-sdk-workshop), and it's useful for any agent that cites internal docs. Add it in the breakout's Python `config.py`:

```python
TOOL_CATEGORIES = ["knowledge"]
```

Two tools come with it: `search_knowledge_base` and `read_document`. The category reads from two files, `knowledge_base.json` and `documents.json`. The pre-built `researcher` and `verifier` sub-agents, which are helper agents enabled through `SUBAGENTS`, also depend on `knowledge`, so keep it in the list if you use either of them.